**Could you give me a feel for what I'd actually type when using the Dragonboat plugin in Claude?**

The Dragonboat listing in the Claude marketplace offers three examples. The first is a search: "Show me all initiatives that are at risk." It returns at-risk items along with their owners and health status. The second creates intake: "Create intake from this meeting note and assign to me." That request parses the notes into structured intake items. The third is an agentic workflow: "Find Q2 2026 portfolio items for the Platform team and create a slide deck." Here the data is filtered, in this case by quarter and team, and then handed off to generate a presentation.